**Q: Who is the instrument-data-to-allotrope skill for, and what kind of request sets it off?**

It is aimed at scientists who need to standardize instrument data for a LIMS (laboratory information management system), a data lake or downstream analysis. The skill, which ships in the bio-research plugin of Anthropic's anthropics/knowledge-work-plugins repository, converts instrument files to Allotrope Simple Model (ASM) JSON or flattened CSV. Its description names four common triggers: converting instrument files, standardizing lab data, preparing data for upload to LIMS or ELN (electronic lab notebook) systems, and generating parser code for production pipelines. A request to get a spectrophotometer export ready for LIMS upload, for instance, matches the third trigger.